Repeating the whole confirmation builder in each tool branch clutters a Java stream loop for Claude Managed Agents. One lambda taking `(toolUseId, allow)` can hold it, mapping the boolean to an allow or deny result and sending the beta event `BetaManagedAgentsUserToolConfirmationEventParams` through the Anthropic Java SDK. The type that fits is `java.util.function.BiConsumer<String, Boolean>`. Below, `call` is a paused tool-use event and `approve` is the application's own function.

```java
BiConsumer<String, Boolean> confirm = (toolUseId, allow) -> {
    var result = allow
        ? BetaManagedAgentsUserToolConfirmationEventParams.Result.ALLOW
        : BetaManagedAgentsUserToolConfirmationEventParams.Result.DENY;
    client.beta().sessions().events().send(session.id(), EventSendParams.builder()
        .addEvent(BetaManagedAgentsUserToolConfirmationEventParams.builder()
            .toolUseId(toolUseId)
            .result(result)
            .build())
        .build());
};

confirm.accept(call.id(), approve(event));
```